# Decision guide: choosing a surface for a Claude Cowork task

Claude Cowork runs on desktop, web, mobile and the Claude in Chrome side panel. With Cowork in the cloud, the first choice isn't binding, since the session belongs to your Claude account and you can move to another surface mid-task. These questions help pick a starting point.

**Is the material already on screen in Chrome?** Start in the side panel. A typical case is kicking off a task while viewing a dashboard, then continuing that session on desktop to handle the downloaded files. The side panel is on all paid plans, though Enterprise owners must enable Claude in Chrome and Cowork in the cloud.

**Should Claude work in a browser?** On desktop you have two options. By default Claude uses the browser built into the Claude Desktop app. If your preferred browser is Chrome, Claude uses your own Chrome by way of Claude in Chrome. Either way, the desktop app stays open while Claude drives.

**Must Claude operate the screen itself?** That is computer use, in which Claude navigates, clicks and types on your screen directly. Keep Claude Desktop open on that computer, because a cloud session doesn't lift the requirement. Computer use comes with Pro, Max and Ultra plans. For Team and Enterprise it is a beta reaching organizations gradually; it doesn't run in tasks started with the "Cowork" option, and works in the new Claude experience, which combines chat and Cowork, after an owner turns it on.

**Will you be away from your desk?** Web and mobile serve Pro, Max, Ultra and Team (beta on Team), and Enterprise when an owner enables them.